Enterprise Managed Auth for Claude connectors (Team and Enterprise plans) has Claude present a signed JWT, the identity assertion, to your authorization server. When the MCP server is behind an MCP tunnel, that authorization server still needs outbound HTTPS. It must reach the issuer of the assertion to fetch keys, which is either `identity.anthropic.com` or your identity provider. It must also reach `claude.ai` if it uses Claude's Client ID Metadata Document to register Claude as a client.